Getting a more trustworthy result than one pass provides can mean letting independent agents challenge one another's findings before anything is reported, or producing a plan from several angles and comparing them. Such checks become repeatable once the plan is written as code, and in Claude Code that code is a dynamic workflow, a JavaScript script orchestrating many subagents. The feature is supported with Anthropic API access, on Amazon Bedrock, Google Cloud's Agent Platform and Microsoft Foundry, and on every paid plan, where Pro users activate it in `/config`.